Two requests can ask Claude for the same weather data and differ in how well they invite parallel tool calls, meaning multiple calls in a single response. One poses a question about Paris and then adds London in a second sentence: "What's the weather in Paris? Also check London." The preferable one joins both cities into a single task: "Check the weather in Paris and London simultaneously." Rewording of this kind is user message prompting, and it works at the level of one specific message.